At a craft brewery, a Go program watches the events of a Claude Managed Agents (beta) session and prints the agent's brewing notes to a tablet in the cellar. After the move to Go SDK v2 for Claude API version `2026-10-21`, the branch that picks out the agent's messages stops building, because the long constant it matched against has vanished.

That constant belonged to a one-value enum, a type made for a required field with exactly one possible value. Go SDK v2 removes those types, and response code now matches the literal string:

```go
// Before
switch event.Type {
case string(anthropic.BetaManagedAgentsAgentMessageEventTypeAgentMessage):
}

// After
switch event.Type {
case "agent.message":
}
```

Nothing differs on the wire, since the SDK sends and reads the same JSON as before. Optional fields, such as `BetaManagedAgentsBashToolConfigParams.Type`, still have their enums, so comparisons on those stay as written.